**Where can I see which MCP proposals are lined up for Core Maintainer review?**

Check the public SEP review queue at https://voting.modelcontextprotocol.io/p/seps. A SEP is a proposal to change the Model Context Protocol or its process. Under SEP-3398 (Release Cycle Updates, a Process proposal created 2026-09-17 and accepted 2026-10-14), the release managers, the Maintainers who coordinate each release cycle, keep that queue up to date.

Every entry records:

- a link to the proposal
- the sponsoring group and its representative
- the named maintainer sponsor, once one is assigned
- the type of review requested
- the readiness date
- roadmap alignment
- the target review cycle

A listing there does not guarantee review time or a place in a release.